Inference hooks prevent, and the Compliance API audits. That rule of thumb settles which feature a Claude Enterprise organization needs. With Inference hooks, an AI security server (an HTTPS service that the organization or its security vendor operates) can deny a governed request, meaning an inference request behind a user's conversation or session, and a denied request never reaches the model. The Compliance API comes into play later, when a team wants to examine what already occurred.